**Q: I put `claudeCode.initialPermissionMode` in our repo's workspace settings so the whole team would start in the same mode. It has no effect. Isn't that the right place?**

Not on current versions. From v2.1.225 of the Claude Code VS Code extension onward, VS Code reads `claudeCode.initialPermissionMode`, the setting that chooses the permission mode new conversations start in, from your user settings. A value set at the workspace level is ignored, which explains what you're seeing.

Move the value into user settings on each person's VS Code. Remote windows are handled differently: anyone working in a WSL, SSH, or dev container window should set it in VS Code's remote settings.